**`toolResultContent` in the TypeScript MCP client**

`toolResultContent(result: CallToolResult)` converts the result of a Model Context Protocol (MCP) tool call into content for an Anthropic `tool_result` block. It appears in the TypeScript "Build an MCP client" tutorial (TypeScript MCP SDK 2.0.0 or higher) as a standalone function placed above the `MCPClient` class. The function exists because MCP and the Anthropic Messages API use different content blocks, so a result cannot go to Claude until it has been converted. It returns an array of text and image block parameters.

```typescript
function toolResultContent(
  result: CallToolResult,
): Array<Anthropic.TextBlockParam | Anthropic.ImageBlockParam>
```